# Design note: what you can take back in a Claude Code cloud session

Several actions in a Claude Code cloud session at claude.ai/code can be reversed, but each has its own window of time and its own place to do it.

**Sending a message.** A message sent while Claude is working waits in a queue until Claude reads it. During that wait, the ✕ on the message withdraws it and puts the text back in the message box, where you can revise it or send something different. The window closes once Claude reads the message. From then on it is part of the conversation.

**Adding a suggested plugin.** When Claude suggests plugins in a card and you select **Add**, the change applies to your claude.ai account, not just the session. Ending the session therefore doesn't undo it, and the plugin stays on. Reversal takes place on the plugin's page on claude.ai. Open the added plugin from the card, select **Manage** to get there, and remove it.

**Archiving a session.** To archive, hover over the session in the sidebar, open its **⋯** menu, and select **Archive**. The session leaves the sidebar's session list and appears in the archived list at https://claude.ai/code/sessions?surface=archived. From that list, the session's **⋯** menu offers **Unarchive**, which restores it to the sidebar.

**Deleting a session.** This action can't be undone. A deleted session disappears from claude.ai/code, and you are asked to confirm first. If you only want finished work out of the sidebar and may need it again, archive it.